**Worked example: the bolta-checks skill during a Bolta session**

This example follows a user who has added the plugin "Bolta for Social Media checks" from the Claude plugin marketplace and, as the plugin's listing directs, has installed it next to bolta. The plugin includes a skill named bolta-checks, which tells Claude to ask the user before any Bolta action that is public, approved, turned down or final.

Suppose the user writes, "Schedule the launch announcement, reply to the first comment on last week's post, and delete the old teaser."

Each of these three requests would have Claude call a Bolta tool of a kind the skill names. The skill is meant to be used when Claude is about to call a Bolta tool that posts, replies, reacts, approves, schedules, turns a post down or deletes, among other actions. Mapped against that list, the request breaks down as follows:

1. Scheduling the launch announcement calls a tool that schedules.
2. Replying to the comment calls a tool that replies.
3. Deleting the teaser calls a tool that deletes.

The skill's trigger is the moment just before such a call, so its instruction is for Claude to ask first and not to report afterwards. According to the plugin's listing, Claude shows what will happen and waits for the user's yes. In this session, the listing's description would mean that the announcement, the reply and the deletion are shown to the user and go ahead only after the user agrees.